HIPAA readiness, Zero Data Retention (ZDR), and customer-managed encryption keys (CMEK) each block the **Request higher limits** form in the Claude Console for Claude Platform on AWS. Holding both IAM actions that the form requires makes no difference: the page shows **Contact sales**, or sending produces an error. Such an organization gives the same details to its Anthropic account representative or to Anthropic support at support.claude.com. Organizations without these settings may use those contacts too.